**Removing ANTHROPIC_API_KEY permanently from ~/.zshrc**

`ANTHROPIC_API_KEY` can be removed permanently from the zsh configuration file with `sed`, which suits users who want Claude Code to run on their subscription instead of a stored API key. On macOS, delete the entry and then apply the change:

```bash
sed -i '' '/ANTHROPIC_API_KEY/d' ~/.zshrc
source ~/.zshrc
```

On Linux, the command omits the empty `''` argument after `-i`:

```bash
sed -i '/ANTHROPIC_API_KEY/d' ~/.zshrc
```